**With server-side fallback, can I still see the refused attempt, or only the one that finally answered?**

You can see both. With server-side fallback on Claude Platform, one response reports each attempt. That matters for cost tracking, since the attempts are charged separately: the refusal at the prices of the model that ran it, if it's billed, and the retry at the fallback model's prices. Reported tokens alone don't show a charge, because a refusal lists its tokens in `usage` whether or not it's billed. Decide that from `stop_details.category` and from whether the refusing model produced output. Server-side fallback also applies fallback credit for you, billing the already-cached part of the conversation at the read price.